Do your customers ("end customers") need to act before they get zero data retention (ZDR) through your Claude Platform product after appearing on Anthropic's eligibility list? No, they don't have to do anything. The remaining work is yours, since ZDR isn't turned on by a match alone. You mark the end customer as eligible, and you separate their traffic. While matching, note the result, the date, and which version of the list you used for every end customer, because marking asks for the list version's ID.